**I've run sales ops for years, and tools that edit CRM records make me cautious. My understanding is that Salesforce in Claude checks with the rep before it writes anything. Do I have that right?**

Yes, that is the default. Salesforce in Claude, the plugin built with Salesforce that Anthropic announced in beta on September 15, 2026, includes CRM updates among the work its 37 skills cover. By default, Claude asks the seller to approve each change before it's written. The approval applies change by change, and it comes ahead of the write. A seller updating an opportunity, for example, is asked to approve that update first. Anthropic describes this as the behavior "by default."